While drawing a data-flow diagram for a Claude-based recipe and meal-planning app, an architect puts a two-way arrow between Anthropic and the customer folder that holds conversation transcripts. For the role that manages that folder, the arrow is wrong.

With Enterprise Frontier Safeguards (EFS) and a customer-held Amazon S3 bucket, the CloudFormation template creates `anthropic-efs-${RoleDigest}-transcripts`. Through this IAM role Anthropic writes transcripts under `transcripts/`, lists them there and permanently deletes them there. Reading one is not possible through it: the policy allows `s3:PutObject`, `s3:ListBucketVersions` and `s3:DeleteObjectVersion` on that prefix, and no `s3:GetObject`. The template's own description of the role says so:

```yaml
Description: Anthropic writes transcripts under transcripts/ through this role, and lists and permanently deletes them there; it cannot read one.
```

The diagram should show write, list and delete for this role, with no read path back.